**Replacing a secret and removing its exposure**

Upgrading self-hosted Claude Managed Agents doesn't cancel a secret that an earlier release exposed. The secret works until you replace it, and where the leak is still open, you close the leak first.

Three cases involve environment keys (`sk-ant-oat01-...`) and can be handled before the upgrade:

- An environment key given to `cma-server-admin` in place of an ID might be in the server log. Search the logs and replace each key that you find.
- When your own worker holds the server API key in an environment variable, agents can read it. Remove it from the worker, and only then replace it and your environment keys.
- When your own workers use the `srt` sandboxing script, sandbox code could read the environment key. Set up the script and its policy again from the documentation in the new archive, then replace the key.

A fourth case concerns the key that signs workers' tokens, stored as the `worker_token_key` row of `store_config`. Suppose you rotated the encryption key because it might have leaked. Someone with the earlier key and an old backup can still sign those tokens. Delete the row during the upgrade, right after the database backup and with every server stopped; the new release creates another key at start. On Docker Compose, work from the old Compose directory:

```bash
docker compose stop cma-server
echo "DELETE FROM store_config WHERE key = 'worker_token_key';" \
  | docker compose exec -T postgres sh -c 'psql -U "$POSTGRES_USER" -d "$POSTGRES_DB"'
```

The service is `cma-onprem` on 0.15.0 or earlier. If the upgrade is already done, stop running work first, use the running stack's directory throughout, and start the new release again.